**Sonnet and Haiku identifiers for Google's Agent Platform**

Claude Sonnet and Claude Haiku each have Agent Platform model IDs on Claude Models on Google Cloud (Google managed). `claude-sonnet-5-6` calls Sonnet 5.6, `claude-sonnet-5-5` calls Sonnet 5.5, `claude-sonnet-5` calls Sonnet 5, and `claude-sonnet-4-6` calls Sonnet 4.6. For Haiku, `claude-haiku-5-5` calls Haiku 5.5. Haiku 4.5 is the exception among these six: its ID, `claude-haiku-4-5@20251001`, ends with an `@` sign followed by a date.